OpenSSL 3 is a prerequisite for moving a Claude Enterprise MCP tunnel install onto a certificate authority (CA) that setup added after the stored CA was lost. The repair uses it for `openssl verify`, which checks that the stored CA signed the stored server certificate. The place of work depends on the deployment tool: a Helm install is switched in the cluster, and a Docker Compose install is switched on its first host, the host where setup runs.